**What's different about Claude fallback credit on Bedrock and Google-managed Google Cloud?**

*We're multi-cloud and share one refusal-handling library. Any traps on those two?*

Two differences apply to both Amazon Bedrock and Claude Models on Google Cloud (Google managed), where fallback credit is in beta.

First, the beta `server-side-fallback-2026-07-01` returns a 400 error there. Have the library send another of the fallback betas, such as `fallback-credit-2026-07-01`, which also makes refusals carry the token fields.

Second, these platforms have no workspaces, so the token from `stop_details.fallback_credit_token` is bound to your caller identity. If one service makes the original call and another sends the retry to the fallback model, run both under the same caller identity.